**Replacing a "please log out of everything" email**

Whenever a staff account at a veterinary clinic chain looks suspicious, the help desk emails the employee a checklist of browsers, phones, and apps to log out of. The help desk's developer wants one call instead.

For Claude Enterprise organizations, the Admin API has that call in beta: `POST /v1/organizations/users/{user_id}/sign_out`, which needs a key with the `write:members` scope. In the Python SDK, which sends the required beta header itself:

```python
client = anthropic.Anthropic()

user = client.beta.organization.users.sign_out("user_01AbCdEfGhIjKlMnOpQrSt")
```

Three things end. Every sign-in session on the person's account ends, on all browsers and devices. Every trusted device, meaning a browser, computer, or phone registered as trusted for sensitive actions, loses that status and has to be registered again. The OAuth tokens issued for this organization end as well. Anything already stored on a device stays there, because the request doesn't delete it.